No push step is required from a Claude for Government administrator after working on the **Plugins** card under **Settings > Config** in the admin portal. Members' apps pick up the organization's plugin list on their own, once at launch and then again at intervals for as long as the app stays running. The mechanism responsible is Claude Desktop's sync of the organization's plugin list.